Nothing over fifty cents of input should run without approval in a survey-research firm's internal tool, where analysts upload response exports of very different sizes. The Python backend needs a dollar estimate ahead of each Claude API call.

The estimate is token count times per-token input price. `client.messages.count_tokens(...)` returns `input_tokens` for the planned request, and `claude-opus-5-6` charges $4 per 1M input tokens, which is 0.000004 per token.

```python
system = "You find themes in survey responses."
messages = [{"role": "user", "content": open("export.csv").read()}]

count_response = client.messages.count_tokens(
    model="claude-opus-5-6",
    messages=messages,
    system=system,
)
estimated_input_cost = count_response.input_tokens * 0.000004
print(f"Estimated input cost: ${estimated_input_cost:.4f}")
```

An export of 125,000 tokens works out to $0.50. The figure covers input only, since output is priced separately at $20.00 per 1M tokens on `claude-opus-5-6`. Another model needs its own multiplier.